Rahul administers laptops for a game studio and has limited Claude Desktop's remote work to the studio's approved build machines. Now designers are passing around clickable shortcuts that name a server directly, and he wonders whether one could be a way around his restriction.

His restriction is the `sshHostAllowlist` key, which limits SSH sessions to approved hosts and is deployed in Claude Code's managed settings on each user's computer. The shortcuts are SSH links, available in Claude Desktop v2.110.0 or later, such as:

```text
claude://code/new?ssh_host=personal-box.example.com
```

A link opens the page for starting a new session on that host, but it doesn't bypass `sshHostAllowlist`. Desktop checks the allowlist when it connects, so the host in a link is subject to the same check. When Rahul shares links himself, he names hosts that his allowlist covers.